LawVu, the platform for in-house corporate legal teams, states in its Claude marketplace listing that its data does not have to be used alone. Users can combine LawVu data in Claude with information from other connected systems. The listing gives CRM and HR platforms as examples, and it names cross-system reporting and analysis as the purpose.